Amazon Bedrock, Amazon Bedrock (bedrock-runtime) and Claude Platform on AWS all let supported Claude models answer without reasoning first, at stable status. So do Claude Models on Google Cloud (Google managed and Anthropic managed), Microsoft Foundry and the Claude API itself. On data handling, eligibility for zero data retention (ZDR) comes with one qualifier: Covered Models are subject to restrictions. The feature with this coverage is turning off thinking.